A developer building a coding helper for a game engine has been cutting the engine's API documentation down to a summary and discarding most sample projects, afraid the full set would overwhelm Claude's context window.

With Agent Skills on Claude Platform, the context window is no reason for that trimming. A Skill is a directory of instructions and bundled files, and those files don't consume context until Claude accesses them. For that reason there is no practical limit on bundled content. A Skill can include comprehensive API documentation, large datasets or extensive examples, and whatever goes unused carries no context penalty.

He can bundle the complete documentation and samples, then reference them from `SKILL.md`, the Skill's main instruction file. A reference file does load into context when Claude reads it, so the token cost follows what a task opens.